**`curl -N` as a streaming test for a Claude Desktop gateway**

`curl -N` is the terminal command used to check whether an LLM gateway for Claude Desktop on 3P (third-party) streams without buffering. Run a streaming `POST /v1/messages` request with it, and aim the request at the hostname that clients use. Then watch the output. Events should print as they are generated. If they arrive in one burst at the end, the check has failed.